On his first morning at a logistics company, Ruben cannot get his coding assistant to answer, and the error mentions his employer instead of him. He wonders whether to report a server outage. Claude Code puts blocks at the organization level in a different category: they are authentication errors.

Five messages fall into this group. `This organization has been disabled` and `Your ANTHROPIC_API_KEY belongs to a disabled organization` say the organization itself is disabled. `Your organization has disabled API key authentication` and `Your organization has disabled Claude subscription access` each name one way of getting access that the organization has turned off. `Claude Code has been disabled for your organization` names the product.

Ruben copies the exact line into his ticket and labels it a Claude Code authentication error, since the wording shows which of these blocks applies.